**Worked example: certifying a revenue query in Claude Data**

Priya, an analyst on her company's data team, wants new dashboards to be able to draw on one approved revenue query. Claude Data supports this with certified queries, a beta feature. A certified query is an official query that the data team has approved, and Claude can reuse it when building new dashboards.

**Is the feature on?** Priya's company is on a Team plan, where Claude Data and both of its beta features (certified queries and live sharing) are on by default. On an Enterprise plan, both beta features are off by default, and Claude Data itself turns on by default on November 20, 2026, unless an owner has already saved a setting.

**Can she certify?** Anyone with write access to a Data artifact can certify, and Priya has write access to the revenue dashboard. Her team could instead use definitions it already keeps in dbt, Looker, or Cube through existing MCP connectors, but she chooses to certify directly in Claude.

**Her steps:**

1. She opens the revenue chart's query and edits it.
2. She turns on "Certify query."
3. She writes her instructions for Claude in "Additional context."
4. She clicks "Test."
5. She clicks "Publish."

The query shows as certified once a check finishes.

**What colleagues see.** Charts built on the certified query carry a badge. A sales manager who wants to check a figure clicks the number or opens the data sidebar.